**What a MessageDisplay hook receives in Claude Code**

Claude Code's MessageDisplay hook event runs while an assistant message streams to the screen. In an interactive session the message is shown in batches, each made of newly completed lines, and the hook is called once per batch. On top of the common input fields that hooks share, the JSON input carries five fields of its own: `turn_id`, `message_id`, `index`, `final` and `delta`.

```json
{
  "session_id": "abc123",
  "transcript_path": "/Users/.../.claude/projects/.../transcript.jsonl",
  "cwd": "/Users/my-project",
  "hook_event_name": "MessageDisplay",
  "turn_id": "0c9e6a2f-7d41-4f4e-9a15-3f4f7c2b8d10",
  "message_id": "5b2a9c8e-1f63-4d8a-b7c4-9e0d2a6f1c3b",
  "index": 0,
  "final": false,
  "delta": "Here is the plan:\n"
}
```

Two of the five are identifiers. `turn_id` is the UUID of the current turn. `message_id` is the UUID of the assistant message on display, and every batch of that message repeats the same value. It is a different thing from the API's `msg_…` id, so it can't be matched against message ids in the transcript.

Two more give position. `index` numbers the batches of a message from zero, and `final` is `true` on the last one. Each message has exactly one final batch. Where one batch stops and the next begins depends on how the text streams, so a hook follows progress with `index` and `final` and doesn't count on any particular grouping of lines.

The last field is the text. `delta` contains the lines completed since the prior batch, with their terminating newlines. It always holds whole lines, apart from the final batch, which may stop mid-line. In Agent SDK and `claude -p` runs there is one call per message, and its `delta` is the entire message.